A budget of 300 requests per minute covers every `GET` and validation request a Claude Enterprise organization sends to the Plugins API, taken together. Requests count against the organization where the key was created, and a key lacking an organization of its own counts against the parent organization. Calls to List Plugin Marketplaces, `GET /v1/organizations/plugin_marketplaces`, draw on this shared allowance, so other Plugins API reads and validations reduce what is left for listing marketplaces.